**Bumped my Zoom Video SDK Flutter plugin version. I should do a clean rebuild, right?**

Right. Under platform-specific issues, the Flutter troubleshooting guide in the Zoom plugin for Claude says to rebuild clean whenever plugin or native versions change, so a plugin bump qualifies, and so would a change on the native side. The guide pairs this with a second check: confirm that the iOS/Android native setup and the package versions match. After your upgrade, do both, comparing the native setup against the package versions and then running the clean rebuild.